# Pull request: move the forecast bot from the Claude Agent SDK to Claude Managed Agents

**Language:** Python. **Target:** Claude Managed Agents, in beta (header `managed-agents-2026-04-01`), on the Claude API. Parts of this pattern don't apply as written on Amazon Bedrock.

**Imports.** Four names from `claude_agent_sdk` are deleted, and one client replaces them. Its `client.beta.agents`, `client.beta.environments` and `client.beta.sessions` namespaces do the rest.

```diff
-from claude_agent_sdk import (
-    ClaudeAgentOptions, ClaudeSDKClient, create_sdk_mcp_server, tool,
-)
+from anthropic import Anthropic
+client = Anthropic()
```

**Tool declaration.** The old code described arguments as `{"city": str}` in `@tool`, then exposed the function through `create_sdk_mcp_server("weather", "1.0", tools=[get_weather])` under `mcp_servers`. That wrapper server is gone. The tool is now a `custom` entry on the agent itself, and the shorthand is spelled out as JSON Schema.

```python
agent = client.beta.agents.create(
    name="weather-agent",
    model="claude-opus-5-6",
    system="You are a concise weather assistant.",
    tools=[{
        "type": "custom",
        "name": "get_weather",
        "description": "Get the current weather for a city.",
        "input_schema": {
            "type": "object",
            "properties": {"city": {"type": "string"}},
            "required": ["city"],
        },
    }],
)
environment = client.beta.environments.create(
    name="weather-env",
    config={
        "type": "cloud",
        "networking": {"type": "limited", "allow_package_managers": True},
    },
)
session = client.beta.sessions.create(
    agent={"type": "agent", "id": agent.id, "version": agent.version},
    environment_id=environment.id,
)
```

**Environment.** This object is new to the codebase. It takes a `name` and a `config`, and the session refers to it through `environment_id`.

**For reviewers.** The program now has four stages in order: agent, environment, session, and then streaming and sending events. The snippet shows the first three together for readability. In production, please check that the agent and environment calls run a single time and that later sessions reuse their IDs.